**How can I find out when a Claude model is going to be shut off? I'd like our dashboard to show a date.**

Call the List Models endpoint of the Claude API, `GET /v1/models`, and read the `retires_at` field on each model in the `data` array. It is an RFC 3339 datetime string that holds the model's currently scheduled retirement date.

Your dashboard should handle two things. The value is `null` while the model's `lifecycle` is `active`, and it is also `null` whenever no retirement has been scheduled, so a missing date is a normal case. The date is also not final: the schedule can be revised until retirement actually occurs. Label it as the current schedule and fetch it again rather than storing it once.